The interview is the optional second step of threat modeling with Claude in Anthropic's guide "Using LLMs to secure source code" (May 27, 2026). The model interviews someone who knows the system well, and the guide suggests Shostack's four questions: What are we building? What can go wrong? What are we doing about it? Did we do a good job? The bootstrap step, which drafts a threat model from code, docs and vulnerability history, should run first. The interview adds context that the model can't get from code or docs.